**Timeline: From Plan to Run for an HTTP-Based MCP Server**

This sequence follows the MCP Server Evaluation Guide in Anthropic's mcp-builder skill. The goal is to test whether a language model can answer hard questions with the tools that an MCP server provides.

**Before writing.** The guide's first tip is to think hard and plan ahead before generating tasks.

**While writing.** Further tips call for realistic use cases that people would actually want done, challenging questions that test the server's limits, and stability through historical data and closed concepts. A question that gives a pull request's exact title and asks who created it misses the mark: a plain keyword search answers it, without deep exploration, understanding, synthesis or analysis.

**While verifying.** The author checks answers by solving the questions with the server's tools. The tasks are solved in parallel so that context does not run out, the answers are accumulated, and the evaluation file is edited at the end. Parallelizing for speed and context management is itself one of the seven tips, as is iterating and refining on what is learned.

**At setup.** The provided harness, `scripts/evaluation.py`, needs its dependencies and an API key. Running `pip install anthropic mcp` is the manual alternative to the first line, and the key shown is a placeholder.

```bash
pip install -r scripts/requirements.txt
export ANTHROPIC_API_KEY=your_api_key_here
```

**At run time.** A Streamable HTTP server must already be running before the script connects. The `-u` flag takes its URL, and `-H` adds an HTTP header, once per header. Both values here are placeholders, and an SSE (Server-Sent Events) server takes `-t sse` instead.

```bash
python scripts/evaluation.py \
  -t http \
  -u https://example.com/mcp \
  -H "Authorization: Bearer token123" \
  evaluation.xml
```